**The `agent-memory-2026-07-22` beta header**

`agent-memory-2026-07-22` is the `anthropic-beta` value for memory store endpoints in Claude Managed Agents (beta). It replaces `managed-agents-2026-04-01` on those requests. Memory version endpoints, which expose the per-mutation snapshots of stored memories, live under `/v1/memory_stores/...` too.

```
anthropic-beta: agent-memory-2026-07-22
```

A memory store request that carries both this value and `managed-agents-2026-04-01` is rejected with a 400. In the Python and TypeScript SDKs, `client.beta.memory_stores.*` calls set the header automatically.